**Listing vaults on Claude Platform on AWS**

*Our team runs on Claude Platform on AWS. Do I just send a bearer API key to list vaults, the way the `api.anthropic.com` call does?*

The AWS form of the beta List Vaults call (`GET /v1/vaults`) differs. It targets a regional `aws-external-anthropic` host and signs the request with SigV4, the AWS request signature, using AWS credentials:

```bash
curl https://aws-external-anthropic.$AWS_REGION.api.aws/v1/vaults \
    -H 'anthropic-version: 2026-10-21' \
    -H 'anthropic-beta: managed-agents-2026-04-01' \
    --aws-sigv4 "aws:amz:$AWS_REGION:aws-external-anthropic" \
    --user "$AWS_ACCESS_KEY_ID:$AWS_SECRET_ACCESS_KEY" \
    -H "x-amz-security-token: $AWS_SESSION_TOKEN" \
    -H "anthropic-workspace-id: $ANTHROPIC_AWS_WORKSPACE_ID"
```

`--user` supplies the access key ID and secret key, `x-amz-security-token` carries the session token, and `anthropic-workspace-id` names the workspace. The region appears in both the hostname and the signing string.